**Q: I exported the ADMX from the Export menu in Claude Desktop's configuration window, and the settings for our claude.ai users are missing. Bug?**

That's expected. The **Export** menu in the configuration window (the one opened by **Developer → Configure Third-Party Inference…**) offers the ADMX template and the Profile Manifest with third-party settings only. For devices that use Anthropic's models through claude.ai, go to **Developer → Export Configuration Template…** instead and keep **Standard Claude Desktop** selected under **Settings to include**. If your fleet also has devices on your organization's inference provider, leave **Third-party inference** selected as well, and the one template will cover both kinds.